Retrying later is the right reaction when the Claude API rate limits a TypeScript application, and the SDK reports that situation as `Anthropic.RateLimitError`. A key that the API finds invalid surfaces differently, as `Anthropic.AuthenticationError`. When the request itself is bad, the class thrown by `@anthropic-ai/sdk` is `Anthropic.BadRequestError`, and its message can be logged.

```typescript
try {
  const response = await client.messages.create({
    model: "claude-opus-5-6",
    max_tokens: 16000,
    messages: [{ role: "user", content: "Hello" }],
  });
} catch (error) {
  if (error instanceof Anthropic.RateLimitError) {
    console.error("Rate limited - retry later");
  } else if (error instanceof Anthropic.AuthenticationError) {
    console.error("Invalid API key");
  } else if (error instanceof Anthropic.BadRequestError) {
    console.error("Bad request:", error.message);
  }
}
```